**Q: I'm new to event streams and a bit lost. When I send a prompt to the claude-cookbooks hosted research agent, what kinds of events come back, and how do I know it has finished?**

The response to `POST /sessions/{session_id}/messages` on the research-agent server in `claude_agent_sdk/hosting/` is a `text/event-stream` with three event types:

```
event: message  — data is a serialized SDK message
                  (SystemMessage | AssistantMessage | ResultMessage)
event: done     — turn complete
event: error    — data is {"message": "..."}
```

A `message` event carries a serialized Claude Agent SDK message, which is a SystemMessage, an AssistantMessage or a ResultMessage. The `done` event is your signal that the turn is complete. An `error` event carries a JSON object with a `message` field, in the shape `{"message": "..."}`.